**Q: Our self-hosted Claude Managed Agents servers wouldn't start before the database restore, so I never listed the paused agents. Can I trust the list I get now?**

Only partly: it lacks the pauses made after the backup. As an administrator, read `GET /v1/agents?include_archived=true` now and note each agent whose `status.type` is `pausing` or `paused`. Then pause every agent, archived ones included. Later, unpause an agent that you didn't note only if you're sure it wasn't paused before the restore.

With a list read before the restore, the job is smaller: pause each agent that you noted. In either case, keep your workers and applications stopped while you do this.